# Briefing: Amadeus Travel Builder plugin for Claude

**What it is.** Amadeus Travel Builder is a plugin for Claude made by Amadeus. The Claude marketplace files it under two categories, Travel and APIs. Its developer tier is Verified, a label given to plugins from developers whose identity Anthropic has verified.

**What it is for.** The marketplace listing presents the plugin as a way to build applications that include travel-related capabilities on live Amadeus data, using the Amadeus Travel Builder APIs. The capabilities it names are flight search, tour and activity recommendations, real-time pricing and booking links, airport and city lookup, and other travel capabilities. The listing says these can be exposed "with no API docs to read first."

**What it includes.** Six components ship with the plugin, and each one is for writing application code against the Amadeus Travel Builder APIs:

- `activity-search`
- `airline-code-lookup`
- `airport-city-search`
- `city-search`
- `flight-search`
- `nearest-airports`

**One component up close.** `airline-code-lookup` shows the pattern that the components share. It is for writing application code that calls the Amadeus Travel Builder APIs to resolve airline codes into names. The input can be an IATA code or an ICAO code, which are two kinds of airline code, and the result is the airline's business name and common name. Codes can be resolved one at a time or in batches.